An engineer at a logistics firm has a limited context window to spend and two things to add to an agent: a link to shipment data and the team's procedure for handling late deliveries. She asks what each addition costs and where it falls short.

Anthropic's comparison of ways to extend an agent covers both. Agent Skills, folders built around a SKILL.md file, provide procedural knowledge and scripts. They load on demand and cost about 100 tokens per skill until triggered. Their trade-off is that triggering depends on a well-written description.

MCP servers provide connections to external tools and data. They load when the agent calls them, and their context cost varies. Their limit is that they "Provide access, not know-how."

Her shipment data therefore belongs behind an MCP server, and the procedure belongs in a skill whose description says clearly when to use it.